Work that spans several files, calls for architectural choices, has to integrate in complex ways with code already in place, or starts from requirements that are somewhat unclear fits one of Anthropic's Claude Code plugins, according to that plugin's README. The plugin is feature-dev, the Feature Development Plugin in the claude-plugins-official repository, and those four kinds of new-feature work make up its README's "Use for" list.